**Writing a request in the unified Claude experience**

A request in the unified Claude experience, where chat and Claude Cowork share one conversation, is typed in the message box and should include three details:

- **Desired outcome:** what the user wants to end up with, like "a one-page summary" or "a spreadsheet with a tab for each region."
- **Format:** how the result is delivered, like a Word document, a slide deck, or a message to paste into Slack.
- **Inputs:** the files, links, or apps Claude should work from.